Project Knowledge is the place in a Claude Project where uploaded files are kept for the whole Project. A resume, an action tracker and a skills log need to be added only once. From then on, every conversation inside that Project automatically has access to them, so the user neither re-uploads the files nor explains the context again. Claude Academy recommends this setup for tracking ongoing career work.